**Letting the Go SDK drive the back-and-forth**

Pet owners message a grooming salon's assistant to find open appointments. Behind it, Go code sends a request to Claude, checks whether Claude asked for a calendar lookup, runs it, sends the result back, and repeats. Each new lookup means touching that plumbing again.

Anthropic's Go SDK has a replacement: the tool runner, `BetaToolRunner`, provided via the `toolrunner` package. A tool is a function that Claude can ask the program to call, and the runner handles the tool use conversation loop automatically. That is why it is recommended over a manual loop. The developer builds tools with `toolrunner.NewBetaToolFromJSONSchema`, hands them to `client.Beta.Messages.NewToolRunner`, and calls `RunToCompletion`.

The tool runner is a beta feature. A manual loop still fits when a tool call needs a person's approval first, or for custom logging or conditional execution.